# Code review: moving a memory history script to Claude Platform on AWS

The script under review lists the versions in a memory store with the beta List Memory Versions endpoint. It was written for the Claude API, and the pull request ports it to Claude Platform on AWS.

**Submitted change**

```bash
curl https://aws-external-anthropic.api.aws/v1/memory_stores/$MEMORY_STORE_ID/memory_versions \
    -H 'anthropic-version: 2026-10-21' \
    -H 'anthropic-beta: agent-memory-2026-07-22' \
    -H "Authorization: Bearer $ANTHROPIC_API_KEY"
```

**Comment 1: the host lacks a region.** On Claude Platform on AWS, the AWS region belongs in the host name. The URL should begin with `https://aws-external-anthropic.$AWS_REGION.api.aws`, and the path after it can stay as written.

**Comment 2: the credential still follows the Claude API form.** The AWS form of this call is authenticated with SigV4, the AWS request-signing scheme. Replace the `Authorization` line with three options. `--aws-sigv4 "aws:amz:$AWS_REGION:aws-external-anthropic"` tells curl to sign the request, `--user "$AWS_ACCESS_KEY_ID:$AWS_SECRET_ACCESS_KEY"` supplies the key pair, and the `x-amz-security-token` header carries `$AWS_SESSION_TOKEN`.

**Comment 3: no workspace is named.** The AWS request identifies its workspace with the `anthropic-workspace-id` header, set to `$ANTHROPIC_AWS_WORKSPACE_ID`. Please add it.

**Comment 4: keep the two Anthropic headers.** The `anthropic-version` and `anthropic-beta` values are the same on AWS as on the Claude API, so those lines need no edit.

**Requested version**

```bash
curl https://aws-external-anthropic.$AWS_REGION.api.aws/v1/memory_stores/$MEMORY_STORE_ID/memory_versions \
    -H 'anthropic-version: 2026-10-21' \
    -H 'anthropic-beta: agent-memory-2026-07-22' \
    --aws-sigv4 "aws:amz:$AWS_REGION:aws-external-anthropic" \
    --user "$AWS_ACCESS_KEY_ID:$AWS_SECRET_ACCESS_KEY" \
    -H "x-amz-security-token: $AWS_SESSION_TOKEN" \
    -H "anthropic-workspace-id: $ANTHROPIC_AWS_WORKSPACE_ID"
```

`$AWS_REGION` now appears twice, once in the host and once in the signing string.